**The `version` field in a listed agent's entry**

`version` selects the exact revision of a saved agent in a Claude Managed Agents (beta) `predefined_agents` list, written as `{"type": "agent", "id": agent.id, "version": agent.version}`. Leave it out, and the entry is still pinned. Both `{"type": "agent", "id": agent.id}` and its shorthand, a bare ID string like `"agent_01J8XkN5uT3vHpLqRfWdY2"`, lock to the referenced agent's latest version at the time the listing agent is created, or at the time an update sends the list. These lists belong to the `multiagent_20261001` type, which isn't available on Amazon Bedrock.